**Q: Syntax check, please: fallback entry, null speed, for the Python, TypeScript, C# and PHP Claude SDKs.**

A: Each SDK has its own form for a refusal fallback entry whose `speed` is null.

Python:
```python
{"model": model, "speed": None}
```
TypeScript:
```typescript
{ model, speed: null }
```
C#:
```csharp
new BetaFallbackParam(model) { Speed = null }
```
PHP:
```php
BetaFallbackParam::with(model: $model)->withSpeed(null)
```

A null differs from leaving the field out. In client-side fallback, where SDK middleware retries a refused request, null removes `speed` from the retry, while an omitted field retries a fast mode request at `"fast"`. In server-side fallback, null means standard speed with the `server-side-fallback-2026-07-01` beta and counts as not set with `server-side-fallback-2026-06-01`.